**Pre-launch checklist: a Messages API integration that uses an MCP tunnel**

Use this list before releasing code that sends Messages API requests to a private Model Context Protocol (MCP) server through an MCP tunnel on Claude Platform. The tunnel, a research-preview feature, connects your workspace to servers inside your network.

1. **Compare the workload's existing retention rules with the feature's status.** MCP tunnels are not eligible for zero data retention (ZDR). If the workload is bound to ZDR, the tunnel does not count as covered.
2. **Make the same comparison for HIPAA.** The HIPAA status of MCP tunnels is "Not eligible." A workload that needs that eligibility does not have it while it uses a tunnel.
3. **Read where the data goes.** "Security model" on the MCP tunnels on Claude Platform page describes the data-flow boundary and the subprocessor. Cloudflare fills that role during the preview, and it receives connection metadata without being able to read MCP payloads.
4. **Find the beta header in the request.** A tunneled Messages API call needs one, and you may pick `mcp-client-2025-11-20`, `mcp-client-2026-09-15` or `mcp-client-2026-11-21`. In the Python SDK, the value is passed to `client.beta.messages.create` as, for example, `betas=["mcp-client-2025-11-20"]`.
5. **Check the credential.** The call must run in the workspace where the tunnel was created. The `workspace:manage_tunnels` scope does not grant access to the Messages API.
6. **Supply upstream authentication separately.** The tunnel carries encrypted traffic to the MCP server but does not authenticate to it, so any OAuth or bearer token that the server requires is still needed.